The test-set delta is the number that matters at the end of a `/claude-api hillclimb` run, in which a Claude-powered app is improved iteratively against a fixed eval. It is the difference between the result on the test set and the starting point on that set. Improvement on the cases that were read during iteration is treated as process and does not count as the result.